**Q: Steps for a cookbook-audit run, in order?**

The cookbook-audit skill in the anthropics/claude-cookbooks repository defines eight steps for auditing a notebook:

1. Read the style guide, `style_guide.md`.
2. Identify the notebook, asking the user for the path if none was provided.
3. Run the automated checks with `python3 validate_notebook.py <path>`.
4. Review the markdown version of the notebook that the script generates.
5. Review manually, evaluating that markdown against the style guide and rubric.
6. Score each dimension, applying the scoring guidelines objectively.
7. Generate the report in the skill's audit report format.
8. Provide specific examples of improvements, with line references, using the style guide templates.

The scripted checks come before the manual read, and scoring comes after both.